**How to finish and deliver a data pack with datapack-builder**

These steps follow the last two phases of the datapack-builder skill, which ships in the investment-banking plugin of Anthropic's financial-services GitHub repository. A data pack is an Excel workbook of standardized company financials. The skill ends with Phase 5 (Quality Control and Validation) and Phase 6 (Final Delivery).

1. **Run all five Phase 5 check groups.** They cover data accuracy, format consistency, structure and completeness, professional presentation, and documentation and assumptions.

2. **Confirm the workbook's structure.** Each required tab should exist and sit in the right order, content should progress from summary to detail, and nothing should be missing. The executive summary has to fit on a single page.

3. **Review the look.** Use borders sparingly and only for structure, indent sub-items by 2 spaces, apply single and double accounting underlines, and choose appropriate column widths.

4. **Check the documentation.** Every normalization adjustment, meaning a change from reported to adjusted figures, needs a written rationale. Citations should give document page numbers, URLs or data source references. Assumptions must be stated clearly and be reasonable.

5. **Write the executive summary.** Open with a company overview of 2-3 sentences on the business model, products or services, and geography. Add a table of key financial metrics: revenue, EBITDA (earnings before interest, taxes, depreciation and amortization) and growth rates. List 3-5 investment highlights, mention notable risks briefly, and include transaction context if it applies.

6. **Save the file.** The filename must contain the company name and the date, in this pattern:

```
CompanyName_DataPack_YYYY-MM-DD.xlsx
```